**Waiting on approval without refreshing a browser tab**

A developer at a furniture-catalog copywriting service keeps reloading a web page, hoping to see that Anthropic has cleared the company's AWS account. The company's admin accepted the terms a short while ago, and nothing seems to have changed.

For zero data retention (ZDR) offered to end customers on Amazon Bedrock, the AWS CLI reports where the account stands in the program:

```bash
aws bedrock get-trusted-access-program \
  --program-identifier anthropic-zdr-platform \
  --region us-east-1
```

The status has to be `eligible` before the developer opts the account in. A short delay is normal, since Anthropic's approval of the account can take a few minutes once the terms are accepted. Past the one-hour mark, the developer should stop waiting and contact the Anthropic account team. Even with `eligible` showing, opt-in waits until ineligible traffic has left the account.